Neighborhood Insights is the feature of Maryland Community Compass, the State of Maryland's free neighborhood development platform, that reports data by census tract. It provides dozens of metrics at that level, including poverty, tenure, cost burden, rental vacancy, and permits. State and county medians come with the metrics, so a tract's figures can be compared with both.